**Q: Does Anthropic use Claude Ship internally? What changed for them?**

Yes. Anthropic's Claude Code team runs Claude Ship on many of its own pull requests. The team said one of the biggest changes is who can act on customer feedback. Its example is a product manager on the team, who can now read a piece of feedback, talk through ideas and tradeoffs with Claude Tag, and have Claude Tag open a pull request. The product manager then moves on to other work while Claude Ship takes that pull request through review, fixes, and an approval decision.